**Secret reference (self-hosted Agent Proxy, Claude Code)**

A secret reference is an optional feature of the self-hosted Agent Proxy that keeps a credential's value on the proxy's side rather than in claude.ai. The credential saved in claude.ai holds only the text `secret:<id>`. That id names an entry in the proxy's secrets file, and the entry in turn names a source for the value. When the proxy needs the credential, it reads the value from that source. For an entry with the id `example-api-token`, claude.ai stores `secret:example-api-token`.